**Q: My TypeScript Agent SDK session runs in `bypassPermissions`, which is fine for most tools, but I want one MCP server's tools to still be reviewed. Can permissions be tightened for just that server?**

Yes, with `setMcpPermissionModeOverride(serverName, mode)` on the `Query` object. It gives one MCP server's tools a stricter permission mode than the session's. Pass `'default'` or `'auto'` to set the override and `null` to clear it.

```typescript
await q.setMcpPermissionModeOverride("deploy", "default");
await q.setMcpPermissionModeOverride("deploy", null); // clear
```

The override only applies while the session is in `bypassPermissions` or `auto` mode, so it never widens what the session allows. Claude Code rejects `'auto'` when the auto mode classifier isn't available to the session. The method needs streaming input mode and TypeScript SDK v0.3.187 or later.